To get a log such as `logs/session.log` onto a new bug-tracker issue, you can ask Claude to attach it to the page's upload field. This succeeds in remote sessions as well as local ones, because Claude Code itself reads the file and passes the contents to the browser. If it fails, two things to check are size and access: the combined size of a single upload is capped at 10 MB, and the session must be allowed to read the file, so a `Read` deny rule stops it. The capability belongs to Claude Code with Chrome.